Sales-assisted and self-serve Claude Enterprise handle payment for consumption differently. With a sales-assisted contract, the organization's token consumption is billed monthly in arrears, which means after the usage has happened. With self-serve Enterprise, the organization prepays credits, and usage pauses when those credits run out. Consumption here is the pooled usage measured in tokens, the chunks of text Claude reads and writes.